A scientist who wants a table of credible evidence on how others use AI can complete the role and research-area blanks below and send the result to Claude:

```
I'm a [your role] and my work focuses on [your research area]. Search for credible sources that show how people have used AI to transform how they work. I want peer-reviewed studies and reports from serious institutions, not blog posts or marketing.

Give me a table: what they did, what evidence there is that it worked, and a link.
```

This is the literature-review template from Claude Academy's AI Fluency for Scientists (beta).